Should-not-trigger queries are test prompts for which Claude ought to leave a skill unused. According to the skill-creator skill in Anthropic's claude-plugins-official GitHub repository, the most valuable ones are near-misses: queries that share keywords or concepts with the skill but actually need something different. It suggests adjacent domains, ambiguous phrasing that a naive keyword match would catch, and contexts where another tool is more appropriate. Obviously irrelevant negatives are to be avoided. "Write a fibonacci function" as a negative test for a PDF skill is too easy and tests nothing.